Right after a pilot customer ran a batch of test conversations, Diego refreshed his reporting script and found none of them. He spent twenty minutes checking for a bug in his code.

The likelier cause is normal delay. Diego's customer-support tool offers linked billing (beta), where customers link their Claude Console organization and Anthropic bills them directly, and his script reads the Usage and Cost Analytics API (beta) with results grouped by `user_profile_id`. Data in that API typically refreshes within four hours and can take up to 24 hours.

Diego should run the query again later and not treat a recent gap as lost usage until a full 24 hours have passed. Any report built on this API should allow for the same lag, since the latest hours may still be incomplete.